To get a Claude Code session moving again after its turn ended with "the prompt to confirm went unanswered", go to the terminal or hosting application that runs it and send a new prompt. For a session running in the background, open the agents view and attach before sending. You can also reply from your own device if the session is a terminal session with Remote Control connected, though the question may or may not show up there. The question to answer is the Fable usage-credits consent prompt, which asks whether to continue on usage credits.